**I installed a Claude Code plugin, but its skill isn't there to run. What has to be true before it shows up?**

The plugin has to be present at three layers, so check each one:

* **Settings**: your settings list the marketplaces you've added and the plugins that are enabled.
* **Disk**: `~/.claude/plugins/` holds what Claude Code has fetched and installed.
* **Session**: Claude Code loads plugins at startup, or when you reload plugins.

A plugin missing from any layer won't give you a runnable skill. For instance, a plugin can be enabled in settings and installed on disk yet not loaded in the current session; reloading plugins or starting a new session covers that layer.